`subscriptions/listen` is a request method in the Model Context Protocol (MCP) 2026-07-28 specification, typed as `SubscriptionsListenRequest`. The client sends it to the server. Its job is to open a long-lived channel on which the client receives notifications outside the context of a specific request. The request's `params` carry a `notifications` filter naming what the client opts in to, and the server MUST NOT send notification types that the client has not explicitly requested.